Two AWS-related offerings got different treatment in infrastructure-as-code support on December 3, 2026. Claude Managed Agents on Amazon Bedrock had three named resource types: memories, memory stores, and agents. Claude Platform on AWS had many of the organization and agent resources available, as did Claude Models on Google Cloud (Anthropic managed). The tool in each case was Anthropic's Terraform provider, which was in beta and used the source address `anthropics/anthropic`.